**Text, images, logging and notifications in the MCP test server**

Four behaviors were sketched for the server that Model Context Protocol (MCP) SDK maintainers were asked to build for conformance testing. Simple text comes from the tool `say_hello`, and an image comes from `show_image`. Structured output together with three logged events (start, process, end) comes from `tool_with_logging`, while structured output with two notifications comes from `tool_with_notifications`. The server exposing these tools was called the everything server, and the request to implement it from a spec appeared in SEP-1730, SDKs Tiering System, created on 2025-10-29.